An `allowed_callers` array limits who can invoke a given tool in the Claude API, and it is the property used for programmatic tool calling, where code inside the code execution sandbox calls tools. It is unavailable on `mcp_toolset` and on the wait tool. The client toolsets `computer_toolset_20260801` and `browser_toolset_20260801` take it in one form only:

```json
{
  "type": "browser_toolset_20260801",
  "allowed_callers": ["direct"]
}
```

All remaining tools support the property.